Short jobs finish cleanly at a yarn shop, where Claude (`claude-opus-5-6`) enters stock counts into an old desktop inventory program. The year-end count, hundreds of items long, fails partway through, even though each screenshot is the same size as the ones accepted at the start.

The number of images in the request is the thing to check. In a long run with the computer use tool, screenshots pile up in the conversation, and one request can come to hold more than 20 images. Past that count, the Claude API holds each image to a stricter limit, and an image over the limit is rejected, ending the run.

The computer toolset in the Python and TypeScript SDKs (beta) never reads or resizes images, so the fix belongs to the developer: scale screenshots and `zoom` images in the driver with the stricter limit in mind, and manage the screenshot history that the conversation carries.